Token size involves a trade-off for language models, Claude included. Larger tokens (a token is a model's smallest individual unit) improve data efficiency in both inference and pretraining, and they are used when possible. Smaller tokens let the model handle words that are uncommon or that it has never seen. The tokenization method chosen can affect performance, vocabulary size, and the handling of out-of-vocabulary words.